**My team is choosing between the two Microsoft Foundry hosting options for an agent with very long tool-use runs. What do we give up on compaction if we pick Azure hosting?**

You give up ten models. Threshold compaction, which automatically summarizes older context at a token threshold, is in beta on the Messages API for both variants, but Microsoft Foundry (hosted on Anthropic) supports 17 models and Microsoft Foundry (hosted on Azure) supports seven. These are listed only for Anthropic hosting:

- Claude Fable 5.2, 5.1 and 5
- Claude Mythos 5.2, 5.1 and 5
- Claude Opus 5.6, 4.7 and 4.6
- Claude Sonnet 4.6

Both variants cover Claude Opus 5.5, 5 and 4.8, Claude Sonnet 5.6, 5.5 and 5, and Claude Haiku 5.5.